Live captions, AI sentiment analysis and compliance logging are the uses that the partner-built Zoom plugin (anthropics/knowledge-work-plugins) proposes for a real-time meeting transcript. Each needs to know who spoke and what was said, and those arrive as `data.speakerName` and `data.text` in the handler for the `transcript` event. The connection behind the events goes to `wss://rtms.zoom.us` with a meeting UUID and a stream ID, and the call that opens it on an `RTMSClient` from `@zoom/rtms` is `joinMeeting`.

```javascript
await client.joinMeeting({
  meetingUuid: meetingUUID,
  streamId: streamId,
  serverUrl: "wss://rtms.zoom.us"
});

client.on('transcript', (data) => {
  console.log(`[${data.speakerName}]: ${data.text}`);
});
```